Whether a session was created decides which webhook a scheduled run sends in the Claude Managed Agents beta. With no session, the event is `deployment_run.failed`, and the error details are on the deployment run, which you fetch. With a session, the event is `deployment_run.succeeded`. That event marks creation of the session, so tracking what the session does next takes a subscription to session events or a fetch of the run to read `session_id`.